An endpoint engineer at a university wants lab computers to fetch their Claude Desktop settings from the campus configuration server without each student signing in for that step. She also wonders what happens when a user's own sign-in token exists alongside the shared credential.

Her case is the bootstrap configuration fetch in a third-party (3P) deployment. As of Claude Desktop v1.32885.1 (2026-08-18), setting either `bootstrapHeaders` (static headers) or `bootstrapHeadersHelper` (an executable that prints headers as JSON) was enough, on one condition: no `bootstrapOidc` provider is configured. The headers then counted as sufficient authentication for the fetch, and no per-user sign-in was required for it. If a per-user sign-in bearer was also present, it still won on the `Authorization` header.

She leaves `bootstrapOidc` unconfigured and supplies the header key through device management or a local configuration file, the only two places it is accepted from.